**`deniedPluginMcpServers` in Claude Desktop on 3P**

`deniedPluginMcpServers` is a managed-configuration key of Claude Desktop on 3P (third-party deployments), an object array available since version 2.16120.0. It holds URL patterns of remote MCP (Model Context Protocol) servers that plugins cannot connect, even when the allow list `allowedPluginMcpServers` permits them. Servers in `managedMcpServers` and servers from the device's org-plugins directory are not affected. Claude Code managed settings usually win without `parentSettingsBehavior: merge`.

```json
{"deniedPluginMcpServers": [{"serverUrl": "https://*.example.com/*"}]}
```